With a demo due tomorrow, the builder of an astronomy-club image stacker needs a Claude agent to run scripts and edit config files on the club's Linux box, where the photos already sit. She would rather not write a program just to relay commands.

The `ant` CLI includes a ready-made worker for self-hosted Claude Managed Agents environments. After creating the environment and generating its environment key in the Console, she starts it:

```sh
export ANTHROPIC_ENVIRONMENT_KEY=sk-ant-oat01-...
ant beta:worker poll --environment-id env_... --workdir /workspace
```

The worker offers six built-in tools: `bash`, `read`, `write`, `edit`, `glob` and `grep`. That covers the demo. The toolset is fixed, so a future custom tool, such as a telescope-schedule lookup, would require the SDK worker instead. The CLI worker also does not mount memory stores.